MCP (Model Context Protocol) servers described in JSON can be handed to Claude Code on the command line at launch. The JSON may live in a file or be written out as a string, and several files or strings can be listed with spaces between them. The CLI flag that accepts them is `--mcp-config`, shown here with a file named `mcp.json`:

```bash
claude --mcp-config ./mcp.json
```